`workspace_ids`, when sent in an update to a Claude API telemetry destination (an organization's OpenTelemetry endpoint), replaces the destination's entire workspace list. Any workspace present both before and after retains its entry and its `created_at`. Sending an empty array clears the list. Omitting `workspace_ids` while keeping the same `type` changes nothing on the list. An update to `type: "all"` also empties it.

```json
{
  "workspaces": {
    "type": "include",
    "workspace_ids": []
  }
}
```